**Post-upgrade cleanup question.** *Self-hosted Claude Managed Agents now runs from the new Compose folder. I figure the previous release left its own volumes behind, and I'd like to wipe them from the old folder.*

Don't. The old folder doesn't manage a separate, retired stack. After an upgrade on Docker Compose, the old and new directories both control the same one. Running this in either place deletes your database:

```bash
docker compose down -v
```

The `-v` option causes the deletion, and the database holds your session history. Recovering by restoring a backup loses everything written after that backup was taken.

It's also worth leaving the old archive, images and settings in place, since you keep them for a rollback.